**Does an MCP task's result need a special parser?**

*I already handle `tools/call` responses. If I run the call as a task under SEP-1686, does the output come wrapped in some new task format?*

It doesn't. SEP-1686 (Model Context Protocol Tasks proposal, created 2025-10-20) has you send `tasks/result` with the task's identifier:

```typescript
{
  taskId: string; // The task identifier to retrieve results for
}
```

The response uses the same structure the original request would have returned without task augmentation, so a `tools/call` task yields a `CallToolResult`. The task must be in `completed` status; for any other status the receiver MUST return an error, `-32602` (Invalid params). You may fetch the result repeatedly while the task remains available. This describes the experimental tasks feature in the `2025-11-25` specification, which SEP-1686 preserves as a historical record.